**Short or empty pages of user preferences**

An empty page, or one with fewer entries than the requested `limit`, can turn up in the middle of a listing of members' saved Claude instructions. A loop that exits on a short page may therefore miss members. With the Claude Compliance API `user_preferences` endpoint, which is in beta and restricted to Claude Enterprise organizations, the listing is finished only when `has_more` is `false` and `next_page` is `null`, and those two conditions occur together.